A continuous-improvement lead is mapping how a bad part becomes a documented fix, and she wants to know which pieces of the Claude for Manufacturing plugin do the work.

The `inspection-to-capa` skill is Chain 2 of that plugin, and it links two member skills:

```
ncr-writeup → root-cause-capa
```

Its reference table says when each is loaded. `../ncr-writeup/SKILL.md` loads for steps 2 and 3, which write the nonconformance report and search history for the same problem. `../root-cause-capa/SKILL.md` loads for steps 4 to 7, which align the data on one timeline, rank candidate causes, draft the 8D corrective-action report and produce the redacted customer pack.

On her map, step 1 is the trigger: an inspection result or a suspect lot starts the chain.